**Controlling how `ant` encodes an inlined file**

Binary files pulled into a Claude API request with a plain `@` path, such as `"@./scan.pdf"`, need no manual base64 step, because the `ant` CLI identifies the file type and handles the encoding. Sometimes a developer wants to decide the encoding instead of relying on detection. For contents that must be sent as plain text, the prefix is `@file://`. For contents that must be base64, it is `@data://`.